Someone writing a small terminal utility wants to type a programming question at the shell and get an answer suited to Python work. They have a sentence describing what Claude should be, and they are unsure where it belongs in the request: inside the list of messages, or somewhere else.

With the Anthropic Python SDK, that sentence is a role prompt, and it goes in the `system` argument of `client.messages.create`. The `messages` list stays separate and holds the user's turn. Setting a role in the system prompt focuses the behavior and tone of Claude Opus 5.6 for the use case.

```python
import anthropic

client = anthropic.Anthropic()

message = client.messages.create(
    model="claude-opus-5-6",
    max_tokens=1024,
    system="You are a helpful coding assistant specializing in Python.",
    messages=[
        {"role": "user", "content": "How do I sort a list of dictionaries by key?"}
    ],
)

print(message.content)
```

The reply is read from `message.content`. The utility swaps in the typed question as `content` and leaves `system` unchanged.